Code that builds a `user` message by adding the person's typed reply and then appending finished tool output produces the wrong order for async tools in the Claude Messages API. The finished output is a late result, a `tool_result` for a call that was earlier answered with `status: "running"`, and the reply now sits ahead of it. Add the `tool_result` blocks to the message first and the text or image afterward. With both in one message, that change in order resolves the 400 error `` `tool_result` blocks must come before other content ``.